At month-end, an operations lead has dozens of wallets and needs to know which ones show a discrepancy in how their token quantities moved from opening to closing.

The TRES Finance Asset Roll Forward report, API type `ASSET_ROLL_FORWARD`, covers this. The tres-report-advisor catalog in the TRES Finance plugin for Claude Code files it under Reconciliation Reports with two tabs: Overview and raw_data (19 columns). Its columns include Open Balance, Inflows, Outflows, Fees, Close Balance and Internal Transfers, all in token units, plus a boolean column named Safety Check.

To investigate discrepancies, the lead filters on Safety Check = False. The catalog also lists the report for month-end reconciliation, for auditor deliverables on asset movement, and for treasury reporting.